Yesterday Ines, a mobile developer, couldn't sign in from her terminal because of an error about emails not matching. IT now says the Okta settings are repaired, and she wants to get back to coding.

Her error in the Claude Code CLI came from an Okta SSO/SCIM email mismatch, where SCIM provisioning and single sign-on (SSO) sent Claude different emails. It affects Enterprise plans and Console organizations using SCIM provisioning. Once the fix and any cleanup are complete, an affected Claude Code user re-runs the SSO login:

```
claude auth login --sso
```

For a Console organization, the command is:

```
claude auth login --console --sso
```

Ines then confirms that the email shown matches her provisioned seat. Claude uses email as the primary identifier for matching SSO logins to seats and requires an exact string match.